**Q: How do I disable the web search limit in Claude Code?**

You can't turn it off, but you can raise it. The cap on WebSearch calls, 200 for an interactive Claude Code terminal session, is controlled by the `CLAUDE_CODE_MAX_WEB_SEARCHES_PER_SESSION` environment variable. Give it a positive whole number:

```bash
export CLAUDE_CODE_MAX_WEB_SEARCHES_PER_SESSION=500
```

With that value, the cap is 500 calls. Choose a number large enough for the whole job, because searches by subagents count against the same limit as those in the main conversation. The variable also gets you more searches in non-interactive mode with `-p` and in the Agent SDK, where the limit applies per turn.